`com.anthropic:anthropic-java` is the Maven Central artifact for the Anthropic Java SDK. The client class, `AnthropicOkHttpClient`, lives in `com.anthropic.client.okhttp` and is created with `fromEnv()`. Calling `client.messages().create` with a built `MessageCreateParams` sends a Messages API request on Claude Platform, here to Claude Opus 5.6, and `message.content()` returns the reply.

```kotlin
implementation("com.anthropic:anthropic-java:3.27.0")
```

```java
import com.anthropic.client.okhttp.AnthropicOkHttpClient;
import com.anthropic.models.messages.MessageCreateParams;
import com.anthropic.models.messages.Model;

static void main() {
    var client = AnthropicOkHttpClient.fromEnv();
    var message = client.messages().create(MessageCreateParams.builder()
        .model(Model.CLAUDE_OPUS_5_6)
        .maxTokens(1024)
        .addUserMessage("Hello, Claude")
        .build());
    IO.println(message.content());
}
```